Shell scripts that feed Claude API resource IDs into `xargs` want plain lines, each holding just an ID. On any list endpoint, Anthropic's `ant` CLI produces exactly that when given `--transform id -r`. If the script wants only the first few results, the CLI can cap the total itself, replacing a pipe to `head`; the flag for that is `--max-items N`. This command lists the IDs of beta Managed Agents agents:

```sh
ant beta:agents list --transform id -r
```